Taking over from a colleague who left, a developer at a textile mill doesn't know whether anyone ever requested a safeguards beta for the loom-fault explainer that runs on Claude Platform on AWS. She would rather not submit a duplicate request.

The **Enterprise Frontier Safeguards** card in Anthropic's Verification Portal answers the question. Enterprise Frontier Safeguards (EFS) is in beta and only eligible organizations can get it. A card that shows **Apply** means the company still has to apply. A card that shows **View** means the company already applied. In that case, she opens the application's page: if it shows **Finish setup**, clicking it leads to the terms, and otherwise the mill waits for Anthropic's decision. If the portal won't open, or none of these cases explains the missing access, she asks the Anthropic account team or contacts support.